No AI tool is opened until the learner has put some answers in writing. What is the product, current or planned, who uses it and which problem does it solve? What is the learner's role, and what must they personally ship? Where is AI already in use, where has it been avoided, and for what reason? These questions belong to the Self-Reflection step that begins the builder brief exercise, which produces a reusable context document for AI in Claude Academy's "AI Fluency for builders" course.